To restrict access to Claude by IP address, an organization's admin can turn to IP allowlisting. Admins who need to enforce tenant restrictions or to configure the security of sessions have Help Center articles for those tasks as well. These three controls, IP allowlisting, tenant restrictions, and session security settings, are the access-security topics among the admin references that Claude Academy gathers for setting up Claude.